A property management assistant reads both past and live activity when it connects, and the developer notices some items handled twice. Worse, a maintenance order was placed on an approval that never took effect. The Claude Managed Agents Python reference tool loop (`anthropic` 2.19.0+, Python 3.11+) handles both problems at the top of its event handler:

```python
seen = set()

def track(event) -> None:
    if event.id in seen:
        return
    if event.processed_at:
        seen.add(event.id)
    elif event.type == "user.tool_confirmation":
        return
    # handle the event by type here
```

Duplicates are filtered by `event.id`, but an ID joins `seen` only when the event has `processed_at`, so a later processed copy still gets through. A `user.tool_confirmation`, the event that allows or denies a tool call, is skipped while `processed_at` is missing. At that point it is merely queued, and the server can still drop it.